Someone who wants Claude to produce a video with their own branding, a spoken narration track and captions that follow the narration word by word can find a plugin for that job in the Claude plugin marketplace on claude.com. Branding, narration and word-synced captions are the three traits that its listing gives to the videos Claude makes. The plugin's name is Video Creation Skills.